Output that never came to match the schema is treated as a failure in a Python manual streaming tool loop for the Claude API: the loop raises an exception and runs none of its tools. The condition shows up on the message returned by `stream.get_final_message()`, whose `stop_reason` field reads `"schema_enforcement_failed"`.

```python
response = stream.get_final_message()
if response.stop_reason == "schema_enforcement_failed":
    raise RuntimeError("output never matched the schema")
tool_uses = [b for b in response.content if b.type == "tool_use"]
```